**A `400` without an error code after flipping a Claude Tag entry**

An update that changes a Bundle's domain entry from allow to block, or from block to allow, fails with `400` and no error code when it carries only the new `action`. Omitted fields normally keep their values in a Claude Tag API update, but this switch has an extra requirement. The same request to `POST /domains/{domain_id}` has to include three fields within `match`, the object that selects requests: `ports`, `methods`, and `path_patterns`. Only Claude Enterprise organizations can use this API, which is in beta.